An ID such as `apikey_01Rj2N8SVvo6BePZj99NhmiT` identifies an API key and is retrieved with the List API Keys endpoint. One such as `wrkspc_01JwQvzr7rXLA5AGx3HKfFUJ` identifies a workspace and appears in the Claude Console or in List Workspaces results. To filter usage by them in the legacy Usage and Cost API, a Claude Console organization passes them to `/v1/organizations/usage_report/messages` in `api_key_ids[]` and `workspace_ids[]`, repeating either parameter for several IDs:

```text
api_key_ids[]=apikey_01Rj2N8SVvo6BePZj99NhmiT&workspace_ids[]=wrkspc_01JwQvzr7rXLA5AGx3HKfFUJ
```

The beta Usage and Cost Analytics API is the recommended starting point for new work.